monday.com's IT agent team, labeled "From ticket to resolution" in an August 2026 claude.com article, consists of three AI agents. The Intake & Triage Agent classifies tickets, auto-resolves common requests, and escalates with full context. The Knowledge Agent detects knowledge gaps and drafts new knowledge-base (KB) articles. The Incident Agent detects incidents, opens war rooms, and triggers post-mortems.